`/claude-api build-eval` is a command in the claude-api skill that runs an interview to build an eval (a set of inputs, a runner and a grading method) for a Claude-powered app. The interview's first question is which use-case or feature should be measured. An argument passed to the command is taken as the answer to that question, and the skill confirms it with the user instead of asking from scratch.